A catering company's menu-costing service receives a notification whenever its Claude agent has news. The task board lists three tickets for the Java endpoint: confirm the sender, check the time on the message, and turn the payload into an object.

One method in the Anthropic Java SDK covers all three. For Claude Managed Agents (beta) webhooks, the HTTP notifications that carry events to a developer's server, `client.beta().webhooks().unwrap(...)` checks the signature, checks the timestamp and parses the event. It either returns the parsed event or throws `AnthropicWebhookException`.

```java
import com.anthropic.core.UnwrapWebhookParams;
import com.anthropic.core.http.Headers;

var webhookEvent = client.beta().webhooks().unwrap(UnwrapWebhookParams.builder()
    .body(rawBody)
    .headers(Headers.builder().putAll(requestHeaders).build())
    .build());
```

Code after this statement runs only when `unwrap` has returned an event, and the handler's error path catches the exception. `rawBody` must be the request body as received, not re-serialized. A client built with `fromEnv()` reads the secret from `ANTHROPIC_WEBHOOK_SIGNING_KEY`.